**Worked example: one topic, three formats with LinkedIn Posts Skills - Automations.app**

Suppose a project manager wants to post on LinkedIn about writing meeting agendas and has added LinkedIn Posts Skills - Automations.app, a plugin from the Claude marketplace. Three of its skills fit different angles on the topic.

**The tutorial.** She starts with `linkedin-educational-howto-post`. The listing says this skill drafts a practical educational post teaching one professional task, with accurate steps and a reproducible example. She narrows the task to drafting an agenda for a weekly team meeting.

**The carousel.** Next she wants slides explaining why an agenda item should name the decision it needs. The `linkedin-document-carousel-outline` skill prepares a slide-by-slide outline for a document post or PDF carousel. It is scoped to one useful professional concept, conveyed with accessible text and evidence, so she leaves her other ideas out.

**The poll.** Finally she wonders when peers prefer to receive an agenda. With `linkedin-neutral-poll-post` she gets a neutral organic (unpaid) poll and text to accompany it. The skill is designed to explore a professional question without treating a convenience sample, here whoever happens to vote, as representative research.

**Where her notes may go.** The plugin's listing calls it instruction-only and says it has no built-in network client or telemetry (automatic usage reporting). That statement concerns the plugin itself. The listing adds that the user's AI host may process inputs remotely, which would apply to the notes she supplies, and that optional authorized tools may send queries or report parameters to providers.